**Why an MCP server can stay small and still work with others**

An author of a Model Context Protocol (MCP) server implements a specific, well-defined capability behind a simple interface and leaves complex orchestration to the host application. A server written this way does its focused job in isolation, yet it can be combined with other servers, since all of them speak the same protocol. Specification version `2026-07-28` states these ideas as two design principles: "Servers should be extremely easy to build" and "Servers should be highly composable."